**Q: I use several connectors in Claude. If I add HealthEx, could my health information slip into one of the others without me noticing?**

Claude has a safeguard for this. In a conversation where HealthEx data is being discussed, you have to consent to each integration, which protects sensitive health data from being shared inadvertently with your other connectors. The HealthEx connection itself is also opt-in: Claude links to your health records through HealthEx only when you explicitly choose to enable the integration. For the details of how Anthropic collects, uses, and protects this information, read Anthropic's Consumer Health Data Privacy Policy.